**Code review: an incomplete setup cell for the Claude Cookbook RAG notebook**

A teammate wants to reproduce Anthropic's Claude Cookbook guide "Retrieval augmented generation" (July 2, 2024). The guide builds and optimizes a Retrieval Augmented Generation (RAG) system with Claude in Python, and its example knowledge base is the Claude Documentation. The submitted setup cell reads:

```python
%pip install anthropic
%pip install pandas
%pip install numpy
```

The pull request description adds, "Only an Anthropic API key is required."

**Comment 1: the embedding library is missing.** Installing `anthropic` is correct, since that package is used to interact with Claude. High-quality embeddings come from a different package, `voyageai`, which this cell omits.

**Comment 2: the data and plotting libraries are incomplete.** Data manipulation and visualization rely on `pandas`, `numpy`, `matplotlib` and `scikit-learn`. The cell has the first two only. The guide's own setup also installs `seaborn`, and it passes `-U` when installing `scikit-learn`.

**Comment 3: the description undercounts the keys.** Two API keys are needed, one issued by Anthropic and one issued by Voyage AI. Please correct the sentence.

The revised cell matches the guide:

```python
## setup
%pip install anthropic
%pip install voyageai
%pip install pandas
%pip install numpy
%pip install matplotlib
%pip install seaborn
%pip install -U scikit-learn
```

Four commands were added: `voyageai`, `matplotlib`, `seaborn` and `scikit-learn`. The change can be approved once the description lists both keys.